A school district's IT specialist installs a small program meant to capture transcripts from Zoom board meetings on an older server, and the process dies with a segmentation fault, a low-level memory crash. The program uses `@zoom/rtms`, Zoom's official SDK for receiving RTMS meeting media in Node.js.

The RTMS SDK quickstart in the partner-built Zoom plugin, kept in anthropics/knowledge-work-plugins, lists this crash among its common issues. Its fix is to upgrade to Node.js 20.3.0 or later, and it recommends Node.js 24 LTS. The same requirement appears next to the install command:

```bash
# Requires Node.js 20.3.0+ (24 LTS recommended)
npm install @zoom/rtms express
```

If the server's Node.js is older than 20.3.0, the specialist upgrades it, preferably to 24 LTS, and runs the program again.